A data analyst messages her team's dashboard agent: "The weekly revenue chart looks low, I wonder why." The developer behind the agent, which runs on Claude Fable 5.1 and is prompted to act without asking, worries that it will rewrite the query when she only wanted an explanation.

Anthropic's autonomy block, the system prompt addition that pushes Claude Fable 5.1 to finish work unprompted, covers this case with an exception:

```text
Exception: when the user is describing a problem, asking a question, or thinking out loud rather than requesting a change, the deliverable is your assessment. Report your findings and stop. Don't apply a fix until they ask for one.
```

Under this paragraph, the analyst's remark calls for a diagnosis. The model is instructed to report what it found about the chart and leave the query alone until she requests a fix. The developer should keep the paragraph when adopting the block.